`asyncio.gather` and `Promise.all` are two ways to run concurrently the `tool_use` blocks (tool call requests) that arrive together in one Claude API response. Concurrency is permitted but not required, because the API prescribes no execution order. A developer may also run the calls sequentially in the order they appear, or combine both approaches to suit the tools. The computer use tool and the browser use tool are exceptions with stricter rules: their batched calls must run sequentially.